Claude for Government gives agency administrators several tools for managing usage on Anthropic's platform. They define user tiers, each with spend limits and model limits that apply per group. They can track usage by user and by model. They also get burndown alerts, which arrive before a balance runs low.